**The `label` prop on a mod `Button`**

`label` is the name of a `Button` element in a Claude Code mod, which is a plugin that can draw interface trees from a `ui.render` hook. In the Desktop app and in the VS Code extension alike, a screen reader announces the button by this prop. Set it to text that works as the button's name. If you leave `label` unset, it defaults to the text inside the button's children. The VS Code extension also draws `label` on a button that has a `children` prop.